A QA engineer files a bug: the team told Claude to run the sentiment scorer, yet one test reply also contained a request to add two numbers. This is expected behavior in the Claude API. Setting `tool_choice={"type": "tool", "name": "print_sentiment_scores"}` guarantees that the named tool is called, but it does not stop Claude from calling other supplied tools in the same turn.

The Claude Cookbook records such a run on `claude-haiku-5-5`. Given "I love my cats! I had four and just adopted 2 more! Guess how many I have now?", Claude Haiku 5.5 returned two `tool_use` blocks in parallel: `print_sentiment_scores`, and `calculator` with input `{'num1': 4, 'num2': 2}`.

For a single call, the team adds `disable_parallel_tool_use=True` inside `tool_choice`. Forced tool choice is accepted on Claude Haiku 5.5; Claude Opus 5.5, Claude Sonnet 5.5 and Claude Fable 5.1 return a 400.